**What `!fork` is for in Claude Tag**

The `!fork` command in Claude Tag (Claude in Slack) is meant for a discussion that has outgrown its thread. It continues the conversation in a new thread, either in the same channel or in another public one. Typical cases are a bug report that turns out to belong in the channel of the team that owns the code, a request that a different team should pick up, and a side question that deserves a thread of its own. The original thread must be in a public channel, and Claude must already be part of it.